**Working through Claude's connector error messages**

A developer whose connector shows "Couldn't reach the MCP server" or "Authorization failed" in Claude can troubleshoot with steps that include checking DNS resolution and diagnosing OAuth discovery for the MCP (Model Context Protocol) server. When the problem goes to support, the request should carry the reference ID for the failure. That is the `ofid_` reference ID.